Priya is a first-year law student, and her torts professor picks students without warning to answer questions about the assigned case in front of the class. That practice is the cold-call, and she wants to rehearse for it tonight. The Law Student plugin in Anthropic's GitHub repository anthropics/claude-for-legal has a skill for this, cold-call-prep, which she invokes as:

```
/law-student:cold-call-prep
```

The skill does three things. It predicts the questions the professor is likely to ask about the reading. It drills her on them Socratically, meaning that Claude asks and she answers. Then it flags where she is shaky, so she knows what to re-read before class instead of going over everything with equal attention.